**Why a session link from Slack shows not-found on claude.ai**

Clicking a link Claude posted in Slack, such as "open the session" in a routine's completion message, can land on a not-found page. That page is what claude.ai shows to anyone without access, in place of a permission error. Access goes only to accounts in the Claude organization paired with the workspace, and among those only to people able to see the Slack conversation. Having asked for the work doesn't make the session yours, because Claude Tag runs channel sessions under Claude's own identity.